# Troubleshooting: Claude Code won't add, read or remove an MCP server

Claude Code connects to MCP (Model Context Protocol) servers, and it can turn down a change to its server list for several reasons. Match the message you see to an entry below.

**`Can't add to .mcp.json: it lists servers at the top level`**
The server entries sit directly at the root of `.mcp.json`. Claude Code expects the project-scope format, in which servers are nested under an `mcpServers` key. Move the entries under that key and add the server again.

**`Can't read .mcp.json: it isn't a regular file or is larger than 2097152 bytes`**
Two conditions produce this message. Either the path isn't an ordinary file, or the file has grown past 2097152 bytes. Check both the file type and the size.

**`Cannot add MCP server to scope: managed`**
The add targeted the managed scope, and Claude Code doesn't add servers there.

**`Cannot add MCP server: your organization's managed settings allow only MCP servers that plugins provide`**
An organization can restrict MCP through its managed settings so that plugin-provided servers are the only ones allowed. While that restriction applies, adding a server yourself fails with this message.

**`Names that start with "claude.ai " are claude.ai connectors, which Claude Code can't remove`**
A server whose name begins with "claude.ai " (note the trailing space) is a claude.ai connector, and Claude Code has no ability to remove it. A shorter variant reads `claude.ai connector, Claude Code can't remove it`. The relevant topic is disabling claude.ai connectors.

The first two messages point to the file itself. The last three describe limits on what Claude Code is able or allowed to change.